Someone who wants Claude's help with drafting, designing or analyzing work kept in a beehiiv workspace needs a link between that workspace and Claude. The Claude marketplace on claude.com lists a connector for this job under the name beehiiv. Drafting, design and analysis are the uses that its listing names, followed by "and more," and a user installs it by choosing "Add to Claude" there.